**Why are my mod's toasts cut off or hidden in the Claude Code VS Code extension?**

*Long toasts get truncated, and my status line vanishes now and then. New to this, so am I doing something wrong?*

Both are behaviors of the chat panel. Toasts and status lines from mods share a single stack placed directly above the prompt box, and panes join that stack when the panel is narrow. Each mod gets one status line there. While a permission request or a dialog is showing, the whole stack is hidden, which accounts for the disappearing act.

Truncation comes from fixed text limits. The panel cuts a status line at 200 characters or two rows, and it cuts a toast at 500 characters. Keep your messages within those lengths to have them shown whole.